A freelance translator has cloned the email-agent demo from the anthropics/claude-agent-sdk-demos repository and wants it to hold a description of who she is. Looking through the agent's data folder, she finds `email-agent/agent/data/PROFILE.MD`, opens it, and sees almost nothing inside. She wonders whether her download was cut short or whether a template went missing.

Nothing is broken. That file is the demo's personal profile, and it ships with a single line, a heading that doubles as the instruction:

```markdown
# Personal Profile - Ask the agent to fill this out
```

There are no fields, sample entries or placeholder text beneath it. The intended way to complete the profile is to have the agent write it, so her next step is to ask the email agent to fill out `PROFILE.MD` for her.